Some people want to type every setup step themselves, and a computer science student trying out an AI money assistant is one of them. The CopilotKit finance assistant quickstart in anthropics/claude-quickstarts starts by hand with three commands:

```sh
npm install
ant apply agents environments
npm run dev
```

The first installs all workspaces. The second runs one time; it uses the `ant` CLI to create the environment and agent and record their IDs in `claude-lock.json`. The third starts the development servers, with the runtime on port 8787 and the web app on port 5173.

Three more commands serve later needs. `npm run build` builds the frontend to `web/dist`. `npm start` runs the production server, which serves the API and the built frontend on one port. `npm run typecheck` typechecks both workspaces.